**Q: I'd like to try our approval policy in Claude Ship first and see what it would do. There's a mode for that, and I assume it's free?**

There is such a mode, but it is billed. A team using Claude Approvals, the Claude Ship agent that applies an approval policy written as a file in the repository, can start in observe mode. Observe mode reports what the team's policy would decide. The Claude Ship agents are billed on tokens through usage credits, separately from the plan's included usage, and that billing applies in observe mode too. A trial run in observe mode therefore still draws on usage credits.